The `org:admin` scope is the OAuth scope that every Claude API federation rule endpoint demands. Each beta endpoint under `/v1/organizations/federation_rules`, whether it reads rules with `GET`, changes them with `POST`, or removes a rule's workspace with `DELETE`, requires an OAuth access token carrying that scope. Admin API keys are not accepted by any of these endpoints, including the read-only List and Get operations.